A newsletter-editing tool shares a build server with other projects, and the server's environment points Claude calls at a different team's workspace. The developer can't change that shared setting but needs the tool's requests to land in its own workspace.

The Claude Platform on AWS SDK client (in beta) reads `ANTHROPIC_AWS_WORKSPACE_ID` from the environment, but a workspace ID passed when the client is created overrides it. In Python:

```python
import os
from anthropic import AnthropicAWS

client = AnthropicAWS(workspace_id=os.environ["NEWSLETTER_WORKSPACE"])
```

`NEWSLETTER_WORKSPACE` is the tool's own variable, not a platform name. The option is spelled differently by language:

| SDK | Option |
| --- | --- |
| Python | `workspace_id` |
| TypeScript, PHP | `workspaceId` |
| Go | `WorkspaceID` |
| Java | `.workspaceId()` |
| C# | `AwsClientOptions.WorkspaceId` |
| Rust | `.workspace_id()` |

A client that can't find any workspace ID fails with an error.